**Claude Code before v2.1.222: rejected claude.ai session tokens**

Before v2.1.222, Claude Code had a different label for a claude.ai connector whose requests failed because claude.ai rejected the token from the Claude Code login. It marked the connector as needing authentication. That label pointed users at the connector's authorization flow, even though completing the flow didn't resolve the state. From v2.1.222, `/mcp` shows such a connector as `session token rejected`, and its detail view reads `claude.ai rejected the session token. Run /login, then reconnect.`